Ingrid leads engineering at a large regulated enterprise. She cannot let changes pile up awaiting review, and she cannot let them ship without enough scrutiny. She also has authority over the planning process, the test pipeline, and deployment rules, so she is able to redesign more than the coding step.

The Claude Academy course "The AI-native SDLC playbook" is written for her setting: large enterprises, and especially regulated ones, where the review queue cannot be allowed to build and code cannot ship under-reviewed. SDLC means software development lifecycle. The course's practices, called plays, assume the reader can change how the organization plans, reviews, tests, and deploys, not only how it writes code. Ingrid's authority meets that assumption. The course also expects that her organization already uses Claude Code.